**How do I keep a weekly Claude Tag pipeline digest consistent from week to week?**

Spell out its contents in the Slack message that schedules it. Naming three items, covering what moved stage, what is stuck and what is coming due, makes the digest read the same way every Monday:

```text
@Claude every Monday at 9am, post a pipeline digest: deals that moved stage last week, deals stalled more than two weeks, and renewals due in the next 30 days.
```

Deals that moved stage last week cover movement, deals stalled more than two weeks cover what is stuck, and renewals due in the next 30 days cover what is coming due. Claude Tag needs a Go-to-market connection in the channel, for example Salesforce, HubSpot or Gong, to pull those records.